Two friends try the same research prompt in Claude Code. Marcus, signed in on a Pro plan, gets a run with only a few agents, while Ines, on a different plan, gets more. Neither has changed any size setting.

The difference comes from the default size guideline, which tells Claude how many agents to aim for when writing a dynamic workflow, a script that coordinates subagents. The default is `medium` (fewer than 10 agents). It is `small` (fewer than 5 agents) for someone signed in on a Pro plan with Claude Code v2.1.271 or later, which is Marcus's situation. He can confirm it in two places: until he chooses a value, the `/config` row marks the value as the default, and the workflow's `Running in background` line names the size in force.